**Stable and beta namespaces for the Files API in Anthropic's SDKs**

The Claude Files API stores a file once and returns a `file_id` that later requests can reference. Anthropic's SDKs expose it through two namespaces, meaning two paths on the client object. The stable namespace is for ordinary work, and the beta namespace is for Files features that are still in beta.

| SDK | Stable | Beta | Beta namespace changed in | Betas go in |
| --- | --- | --- | --- | --- |
| Python | `client.files` | `client.beta.files` | 1.2.0 | `betas` |
| TypeScript | `client.files` | `client.beta.files` | 0.122.0 | `betas` |
| C# | `client.Files` | `client.Beta.Files` | 12.44.0 | `Betas` |
| Go | `client.Files` | `client.Beta.Files` | 1.68.0 | `Betas` |
| Java | `client.files()` | `client.beta().files()` | 2.59.0 | `.addBeta()` |
| PHP | `$client->files` | `$client->beta->files` | 0.45.0 | `betas` |
| Ruby | `client.files` | `client.beta.files` | 1.67.0 | `betas` |
| Rust | `client.files()` | `client.beta().files()` | 0.1.0 (first release) | `.add_beta()` |

From the listed release onward, the beta namespace stops sending the old `files-api-2025-04-14` beta header. It returns the same response shapes as the stable namespace, with type names that carry a `Beta` prefix. The PHP beta classes live in `Anthropic\Beta`.

Earlier releases behave differently, since their beta types mirror the shapes that `files-api-2025-04-14` returns. An application that relies on those older types should remain on an earlier release until it has migrated away from them.

Using a beta Files feature takes two steps: call the beta namespace, and pass that feature's beta in the place named in the last column.